**Won't archiving a Managed Agents environment kill the sessions running in it? That's why I've been avoiding it.**

It won't. Archiving a Claude Managed Agents environment makes the environment read-only, and existing sessions continue. In the Claude PHP SDK you archive by ID through the beta environments client:

```php
$client->beta->environments->archive($environment->id);
```

Read-only is the effect to plan for, so make any changes you still want to the environment before you archive it. Archiving also differs from deleting. `$client->beta->environments->delete($environment->id)` works only if no sessions reference the environment, which makes `archive` the call that fits an environment whose sessions should keep going.